The MCP connector is the Claude API feature that connects Claude to third-party remote MCP servers. A remote MCP server is a server deployed by a company to offer remote access to services and tools through the MCP protocol. With the MCP connector, a developer can use those servers with Claude. Anthropic provides the connector, and the third-party companies provide the servers it connects to.